Outside counsel for a medical device maker has a problem: the parties are still arguing in briefs over what a key claim word means, yet the client wants a chart now. The `/claim-chart` skill in Anthropic's litigation-legal plugin handles the uncertainty directly. For every flagged term, it tells Claude to state the construction or constructions under which the mapping works and those under which it fails. A construction is an interpretation of a claim term. If a Markman order exists, meaning the court's order construing the terms, Claude is to apply it. If claim construction briefing is underway, as here, the chart is built under each side's proposed construction. Counsel can therefore see where the mapping survives the opponent's reading and where it depends on the client's own.